**Reviewing a colleague's Go agent loop: there's an empty-results check after we've already confirmed the stop reason is `tool_use`. Dead code?**

Leave it in. Rarely, a response from the Claude Messages API stops with `tool_use` yet contains no tool call. Your loop over `resp.Content` then finds no `anthropic.ToolUseBlock`, and the slice of tool results stays empty. Without the check, spreading that slice into `anthropic.NewUserMessage` would add an empty user message, which you shouldn't send. A manual loop in the Anthropic Go SDK exits at that point:

```go
if len(toolResults) == 0 {
    break
}
messages = append(messages, anthropic.NewUserMessage(toolResults...))
```

The check belongs after the results are collected and before they are appended to the history.